**Q: My coworker and I both chat with Claude, but she seems to get way more messages than I do before hitting a limit. Isn't the cap the same for everyone?**

No, the cap isn't shared across all users. How many messages you can send to Claude depends on which plan you're on: Free, Pro, Max, Ultra, Team or Enterprise. If she's on a different plan, that alone could explain the gap. Plan isn't the whole story, though. Two people on the same plan can still hit their limits at different points, because things like message length, attachment size, the model chosen and tool use also count toward usage.